On nginx, the `add_header` directive sets the cross-origin isolation headers that a Zoom Meeting SDK Web app needs for SharedArrayBuffer, the web API for shared memory in JavaScript. The Zoom plugin in Anthropic's knowledge-work-plugins repository places two such directives, each ending in `always`, inside the `location /` block:

```nginx
server {
    location / {
        add_header Cross-Origin-Opener-Policy "same-origin" always;
        add_header Cross-Origin-Embedder-Policy "require-corp" always;
        # ... other config
    }
}
```